`Anthropic::VertexClient` is the Ruby client for Claude Models on Google Cloud (Google managed). Two Bundler commands install what it needs:

```bash
bundle add anthropic
bundle add googleauth
```

The PHP counterpart is `Anthropic\Vertex\Client`, and a single Composer command installs both of its packages:

```bash
composer require anthropic-ai/sdk google/auth
```

Note that Ruby's name joins "Vertex" and "Client" into one word, while PHP's separates them.